**Q: I turned off per-round approval, so the hill-climbing loop will never pause for me, correct?**

Not quite, because eval hill-climbing on a Claude app has two separate approval mechanisms. The first is `approve_each_round`. When it is set, every round waits until you say yes to its diff and one-line rationale, and a no is logged as a reverted round with your reason in `change.md`. The second depends on what the patch touches. If a round's patch changes any path listed in `_state.json.harness_paths`, the next run stops for `--approve-harness`. You are shown the diff and the loop waits for your OK, so such a round cannot run unattended.